# How to monitor failed SSH checks from Claude Desktop in an OpenTelemetry collector

Claude Desktop checks the sandbox and, in version 3.6556.1 or later, the organization's policy on the host of an SSH remote session. Failed checks can be sent to your collector.

1. **Turn on export.** Set `otlpEndpoint` in Claude Desktop's configuration, and make sure `otlpDesktopLogLevel` isn't `off`, because that value suppresses these events.

2. **Filter by service.** The events arrive with `service.name` equal to `claude-desktop`.

3. **Watch `desktop_ssh_sandbox_check_failed`.** Its `reason` is `cannot_start`, `unsupported`, `overridden`, or `unknown`, and its `backend_kind` is `ssh`. The attribute `sandbox_on` is `false` when Claude Code reports no running sandbox, `true` when it reports one that Claude Desktop can't match to your policy, and missing when Claude Code gives no answer on that point.

4. **Watch `desktop_ssh_policy_check_failed`.** A `reason` of `rules` means Claude Code listed none of the sent deny and ask rules as managed policy. A `reason` of `claude_code` means Claude Code itself reported leaving your policy out. Here `backend_kind` is `ssh`, or `wsl` for a Code session in WSL.

5. **Count sessions rather than events.** Both events include `session_id`, Claude Desktop's ID for the session. One session can emit an event several times, so count distinct values.

6. **Find the host through the user.** Neither event names the machine. Use the user attribution attributes to identify the person, then ask which host was involved.

An empty result needs care. No sandbox event is sent for a start refused under `sshHostSandboxUnavailable` set to `refuse`, or for a sandbox that passes its check and breaks afterward. When a policy check later passes, no event announces it.